**Q: The browser page for the Claude Word add-in doesn't show my company's name. I figured I'd hit "Authorize" anyway since I'm signed in. Fine?**

Don't select it yet. When you sign in to the Claude for Microsoft 365 add-in, select "Authorize" only after the page shows "Authorizing for" with your organization's name. If it shows something else, select "Switch organization", pick the right organization, and then select "Authorize". If you can't switch to it, select "Decline" and log out of claude.ai in that browser. Then select "Log in" in the add-in again and sign in with your work Claude account. The check matters because your admin's Enterprise Admin Console settings apply only to members who sign in to that organization.